**After the final result: silence, but not deletion**

The final result is the last `tool_result` that an async tool call on the Claude API receives. Once it has been sent, the call is closed: the application sends nothing further for it and drops any output that turns up afterward. Closing doesn't free the history, though. The call and its first result remain in `messages` for as long as `messages` contain a later result of that call.